# How to start a Python Agent SDK session in a directory you don't trust

An Agent SDK session takes its working directory from the `cwd` option. The `setting_sources` option in Python (`settingSources` in TypeScript) selects which settings the session loads.

**1. Restrict the sources to the user level.** Passing `setting_sources=["user"]` makes the session skip the directory's settings, its hooks and its `.mcp.json` servers.

```python
import asyncio

from claude_agent_sdk import ClaudeAgentOptions, query


async def main():
    async for message in query(
        prompt="What files are here?",
        options=ClaudeAgentOptions(
            cwd="/path/to/untrusted-project",
            setting_sources=["user"],
        ),
    ):
        print(message)


asyncio.run(main())
```

**2. Review what the account contributes.** Hooks and MCP servers configured at the user level, for the account running the process, keep running in the working directory. Look for hook commands written as relative paths. A hook set to `./check.sh` picks up the untrusted directory's `check.sh`.

**3. Decide whether to drop user settings too.** An empty list skips the account's user-level hooks and MCP servers as well. In the Python SDK, an empty list takes effect only from a certain release onward, so confirm that the installed release honors it. Some inputs load regardless, managed policy settings among them.

**4. Test the result.** Create a test directory whose `.claude/settings.json` has a `SessionStart` hook that writes a file, point `cwd` at it and run the script. The file should not appear. Remove the `setting_sources` line and run the script again; this time the file appears, which shows that the option was what suppressed the hook.

Claude can still read and act on the directory's files, so apply isolation as well when the contents are untrusted.